**We run Claude Code through Amazon Bedrock, and auto mode's "temporarily unavailable" error comes back on every single retry. What should I check?**

When it never clears on Amazon Bedrock, verify that your account is able to invoke the model named in the message. That model is the one auto mode uses to classify actions, and it appears at the start of the text, as in `<model> is temporarily unavailable, so auto mode cannot determine the safety of <tool> right now`. The fix depends on the kind of model ID. For a standard Amazon Bedrock model, confirm that your IAM policy permits invoking it. For a Mantle model ID, contact your AWS account team.